Four sales reps keep a private multi-person conversation in Slack and bring Claude into it. One asks the administrator to connect their CRM credentials to just that conversation. Meanwhile, a director asks the same administrator to silence Claude in all such conversations, since the work there bills to the organization.

Both requests concern group DMs, and Claude Tag has no switch for group DMs alone and no settings for a single one. The administrator can't attach an access bundle (the set that holds credentials and plugins) to one group DM, and can't turn Claude off in one.

The director's request has a cost. Claude can't be stopped from answering in group DMs without also being stopped in one-to-one DMs or in the workspace's channels, so the administrator has to weigh that before changing anything.